After `transcript_page_read_limit_exceeded`, the Claude Compliance API's 400 code for a transcript page too large to read, a client that was using `order=desc` rereads the local session oldest first from `GET /v1/compliance/apps/sessions/local/{session_id}/messages`. For that pass through the pages, set the client's request timeout to at least 5 minutes. Lowering the `limit` parameter is not a reliable way to avoid the error.